Yuki's team launches a fresh Kubernetes Job for every piece of work Claude takes on, and she can't tell where the CPU and memory numbers belong. She operates a Claude Code self-hosted environment (public beta, Team and Enterprise plans) with on-demand runners, where her `spawn-runner` hook submits the workload that becomes a runner.

The values go on that submitted workload, for example in the Job's pod template. Because each runner handles one session, each container gets one session's values. The suggested start is 4 GiB of memory for both request and limit, a 2 CPU request, and a 4 CPU limit.

The same sizing applies to any runner started with `--capacity 1`, the flag value that restricts it to one session at a time. Anthropic's hardening guidance recommends `--capacity 1`.